Three sequencing failures marked two earlier runs of an agent that builds full-stack apps from GitHub issues: infrastructure (CDK) and Lambda handler code were written at the same time, CI/CD deployment was never awaited, and the frontend never received `VITE_API_URL`, the variable holding the API's URL. These were the runs for issues #17 and #22, as described in CLAUDE.md of the archived AWS re:Invent 2025 repository anthropics/riv2025-long-horizon-coding-agent-demo. As of 2026-02-26 that project was configured with the model `us.anthropic.claude-opus-4-6-v1`.